**Why an organization with ZDR can't use Claude in Slack through Claude Tag**

An organization with Zero Data Retention, abbreviated ZDR, enabled will find one way of working with Claude unavailable. The product in question keeps the transcripts of its sessions and the memory of its Slack channels, and that retention is the reason it is unavailable under ZDR. That product is Claude Tag, in which Claude reads and posts in the Slack channels it has been added to.